Microsoft Foundry (hosted on Anthropic) has classifier refusals available through the Messages API. They are responses that hold no answer, or a partial one, because a safety check declined the request. Twelve models are listed: Claude Fable 5.2, Claude Mythos 5.2, Claude Fable 5.1, Claude Mythos 5.1, Claude Fable 5, Claude Mythos 5, Claude Opus 5.6, Claude Opus 5.5, Claude Opus 5, Claude Sonnet 5.6, Claude Sonnet 5.5 and Claude Haiku 5.5.